**Q: An old job of mine calls `claude-opus-4-1-20250805` and now every request errors. Outage?**

It's a retirement. Claude Opus 4.1, whose model ID is `claude-opus-4-1-20250805`, was retired on August 5, 2026, and all requests to it on the Claude API now return an error. Retrying won't help.

The recommended upgrade is Claude Opus 5, so change the job's model ID to `claude-opus-5`. If you are a researcher whose work depends on Claude Opus 4.1 specifically, you can request ongoing access through the External Researcher Access Program.